`billing_policy` is the request body field that selects the payer in Linked billing (beta). Set to `{"type": "billing_policy", "bill_to": "user_profile"}`, it bills the Claude API request to a linked customer. The request must also name the user profile that holds the customer's connection and carry the `user-profiles-billing-2026-10-01` beta header. In Python:

```python
client = anthropic.Anthropic()

message = client.beta.messages.create(
    model="claude-opus-5-6",
    max_tokens=1024,
    messages=[{"role": "user", "content": "Hello, Claude"}],
    betas=["user-profiles-billing-2026-10-01"],
    user_profile_id="uprof_01HV9Z",
    billing_policy={"type": "billing_policy", "bill_to": "user_profile"},
)
```